Seeing how a long conversation ended is quicker when the latest messages are read first. For sessions on users' machines, the Claude Compliance API (Claude Enterprise organizations only) delivers transcript messages oldest first unless told otherwise. Pick the direction before paginating, since a cursor works only under the order it was issued for and returns a 400 under the other one. To go newest first, begin a new walk on the local session messages endpoint with `order=desc`.